`max_items` is an optional Number argument of the `anthropic_models` data source in the Anthropic Terraform provider. It sets the maximum number of items, meaning model entries, that the data source fetches. When the argument is left unset, every item is fetched, and a value of 0 has the same effect as leaving it out. This block fetches at most five models:

```hcl
data "anthropic_models" "first_five" {
  max_items = 5
}
```